To spot declined questions, a homework-help site searches each reply for phrases such as "I can't help with that." The matching is fragile, and the team wants a dependable signal as it moves to Claude Opus 5.6.

The Messages API provides one. Claude Opus 5.6 has safety classifiers that can decline a request, and the response then carries `stop_reason: "refusal"`. With the Python SDK, the site tests that field in place of the wording:

```python
response = client.messages.create(...)

if response.stop_reason == "refusal":
    # Handle refusal appropriately
    pass
```

The reason for the decline is in `stop_details.category`, which holds the refusal category. SDKs spell this field differently: Java and PHP use `stopDetails.category`, while C# and Go use `StopDetails.Category`.